**External Storage in the Anthropic Terraform provider**

The Anthropic Terraform provider manages an Anthropic organization and its Claude Managed Agents resources as code. It is in public beta, so breaking changes may require configuration updates, and `anthropics/anthropic` is its only official source address. One of its data sources, `anthropic_beta_external_storage`, describes External Storage: a storage bucket that lives in the organization's own cloud account. Anthropic writes inference data to that bucket from each workspace the storage is attached to.

Two conditions govern access. The provider has to run with an organization-level credential, and Anthropic has to have enabled External Storage for the organization. When the feature has not been enabled, the API returns a 404.

To put the storage to use, a configuration attaches it to a workspace through `inference_data_privacy` on `anthropic_beta_workspace`. The link is therefore declared on the workspace side, and the workspaces attached this way are the ones from which Anthropic writes inference data to the bucket.

The data source reports the state of the storage through its `status` attribute, which contains four nested attributes, all of them read-only: `active`, `available`, `draining` and `pending_configuration`. The first three carry a `healthy` boolean that says whether the bucket passed its latest recorded check. That value can stay `true` after the bucket stops working, so the provider documentation says not to use it for monitoring.